# Questions about model access for Claude Security on Bedrock and Foundry

The Claude Security plugin's GitHub Action scans code in CI and calls Claude models through whichever cloud account it is given. These answers cover making those models reachable.

**Can the job accept Bedrock model agreements itself?**
No. The job's IAM role cannot do it, so an AWS admin submits Anthropic's use case form and accepts each model's offer using `aws bedrock create-foundation-model-agreement`. Fable has one earlier requirement: the admin sets the data retention mode that AWS's model card names.

**What is the equivalent work on Microsoft Foundry?**
Three models are deployed under their own names, `claude-fable-5-2`, `claude-sonnet-5` and `claude-opus-4-8`. The Marketplace terms are accepted at the first deployment.

**Which Bedrock resources may the role invoke?**
Its only policy allows `bedrock:InvokeModel` and `bedrock:InvokeModelWithResponseStream` on four patterns:

```
arn:aws:bedrock:*:*:inference-profile/us.anthropic.claude-*
arn:aws:bedrock:*:*:inference-profile/global.anthropic.claude-*
arn:aws:bedrock:*::foundation-model/anthropic.claude-*
arn:aws:bedrock:::foundation-model/anthropic.claude-*
```

**Does a Bedrock region other than `us-west-2` change the model names?**
It can. The `aws-region` value always changes. If the region's prefix is something other than `us.`, the prefix also changes in `default_sonnet_model`, in `default_opus_model` and in the policy above.

**Why would the action refuse an application inference profile's ARN?**
An ARN supplied in the `model` input alone is refused. The working arrangement adds each ARN to the IAM policy, puts it in its model's input line, and sets `model: opus`.